**We're drafting a charter for an MCP group, and one of the general governance rules doesn't suit how we work. Can our charter just say something different?**

No. Under SEP-2149, the Model Context Protocol proposal on group governance and charters (created 2025-01-15, Final), the Group Governance rules apply to every Working Group (WG) and every Interest Group (IG), and an individual charter cannot override them. Your charter is where the group defines its own mission, scope and operations within those shared rules. Some rules do differ between WGs and IGs, and wherever that happens the difference is stated explicitly in the governance rules. SEP-2149 preserves the design as accepted, so any later changes won't show up in its text.